**Q: I thought the Claude compliance feed only logged changes. Does just looking at organization invites show up too?**

It does. The Claude Compliance API activity feed (`GET /v1/compliance/activities`) has two activity types for access to organization invites.

`org_invite_viewed` is recorded when an organization invite was viewed. Its `invite_id` field holds the tagged ID of the invite that was viewed.

`org_invites_listed` is recorded when organization invites were listed. This one has no `invite_id` field; it carries `actor` plus the optional `type`, `id`, `created_at`, `organization_id` and `organization_uuid`.

To trace views of one particular invite, filter on the first type and match `invite_id` in the results:

```
GET /v1/compliance/activities?activity_types[]=org_invite_viewed
```